When an iPhone or iPad is set to a text size above the default, the text in a widget made by Claude gets larger wherever space allows. At accessibility text sizes, a large widget displays less content so that the text can be bigger. Changing the widget's own size takes a touch and hold followed by a tap on a size, and the same touch and hold offers "Edit Widget" for displaying a different one. This behavior belongs to custom widgets in Claude for iOS, a beta feature for Pro, Max, and Ultra users.